A platform owner at a small software company discovers that some developers send Claude Code traffic through relay services of their own choosing. She wants company machines to use Anthropic directly and has been asking people to remove those addresses by hand.

Claude Code can enforce this with the `allowedProviders` key. In a managed settings file or MDM policy, she sets it to `["anthropic"]`:

```json
{
  "allowedProviders": ["anthropic"]
}
```

Claude Code then refuses to start a session that uses an LLM gateway, meaning a service that sits between Claude Code and the model provider. The setting requires Claude Code v2.1.285 or later.

The block is wider than gateways: sessions that use a cloud provider such as Amazon Bedrock are refused as well, so she should check whether any team depends on one. If managed settings arrive from several sources, such as a file and server-managed settings, the key belongs in each.